**Context quality and incorrect answers**

Context, the information present in Claude's current conversation, has a large effect on whether an answer is right. When a large language model (LLM) such as Claude produces incorrect information, the cause is usually context that is missing, incorrect or low in quality. Some questions can't be answered from training alone. For those, adding relevant context to the question can make the task noticeably easier for the model.